"We're on Foundry" is all the client told a contractor who is building a tenant-repairs chatbot. The bot must adopt after-hours rules when the office closes in the middle of a conversation, and the contractor planned to use Claude Fable 5.2.

That rule change is a mid-conversation system message, a `role` `"system"` entry appended to `messages` through the Messages API. Before picking a model, the contractor has to ask which hosting option the client uses, since support on Microsoft Foundry depends on it.

Microsoft Foundry (hosted on Anthropic) lists 13 models, including Claude Fable 5.2. Microsoft Foundry (hosted on Azure) lists six: Claude Opus 5.5, Claude Opus 5, Claude Opus 4.8, Claude Sonnet 5.6, Claude Sonnet 5.5 and Claude Haiku 5.5. The three Fable models, the three Mythos models and Claude Opus 5.6 appear only on the Anthropic-hosted list.